**Subclass catching and first-match arms in the Claude API SDKs**

An error class in the Claude API SDKs for Java, PHP and Ruby catches its own subclasses as well as itself. A Rust `match` on `CallError` has a similar effect, since the first arm that fits wins. Either way, the narrower handler goes on top:

```rust
match err {
    CallError::Api(error) if error.kind() == ApiErrorKind::RateLimit => { /* 429 */ }
    CallError::Api(error) => { /* any other error response */ }
    _ => { /* remaining failures */ }
}
```

`*anthropic.Error` in the Go SDK works differently. It is the SDK's single error type, with no class hierarchy, and you compare its fields.